A new hire at a web agency is told to get vulnerability scanning working in Claude Code by the end of the morning, and she has never added a plugin before. Anthropic's Jul 22, 2026 changelog gives two steps for the Claude Security plugin, which is in beta. First she opens the plugin command and installs `claude-security` from the official Anthropic marketplace:

```
/plugin
```

Once it is installed, she starts the plugin with its own command:

```
/claude-security
```

The plugin then maps the repository, sends agents to look for vulnerabilities, has separate agents verify each finding, and can draft patch files for her to review and apply. The name to look for in the marketplace is `claude-security`.